**Example `bands.yaml` for CI test failure rate**

`bands.yaml` defines how the Claude monitoring loop in Claude Academy's AI-native SDLC playbook responds at each distance from a metric's mean, measured in standard deviations (sigma). The playbook's example monitors CI test failure rate:

```yaml
metric: ci_test_failure_rate
baseline: rolling_30d
rules: western_electric
tiers:
  1sigma: { action: log }
  2sigma: { action: diagnose,
            tools: "Read,Grep,Bash(gh run view *)" }
  3sigma: { action: propose,
            routes: [pull_request, runbook:rollback-deploy] }
```

To apply the same file to a production metric, the playbook changes only the first line, to `metric: status_5xx_rate`.